**Q: Our Claude Desktop deployment uses Claude Platform on AWS, not Bedrock. Is signing in with an AWS profile on the SSH host a Bedrock-only thing?**

It isn't, as long as you run Claude Desktop 20.12914.0 or later. From that version, the same host setup steps for SSH remote sessions also cover an AWS profile on Claude Platform on AWS. The difference is in permissions: give the profile that provider's permissions where the Bedrock setup calls for Amazon Bedrock's. The host must run Linux or macOS.

One exception applies to both providers. If your deployment uses in-app AWS sign-in (IAM Identity Center), those profile steps aren't the route, and users sign in on the host instead.